The IB Terminology Reference of the ib-check-deck skill (pitch-agent plugin, Anthropic's anthropics/financial-services repository) gives investment banking (IB) replacements for casual growth and margin language. "A lot of growth" becomes "significant growth" or "X% growth". "Pretty good margins" becomes "attractive margins" or "margins of X%". "Getting bigger" becomes "pursuing growth" or "expanding operations". In these entries, X stands in for the actual percentage.